The PHP backend of a museum audio-guide service makes all its outbound calls through one shared HTTP object, `$httpClient`. The developer adding Claude-written exhibit captions wants those requests to travel through it too.

The Anthropic SDK lets you replace its HTTP client, the component that actually sends the request, at the moment the SDK client is created. In PHP the setting is `requestOptions: ['transporter' => $httpClient]`. The other languages use their own names:

| SDK | Setting |
| --- | --- |
| Python | `http_client` |
| TypeScript | `fetch` |
| C# | `HttpClient` |
| Go | `option.WithHTTPClient()` |
| Java | `ClientOptions.builder().httpClient()` |

Ruby is the exception: it has no such replacement at client creation, and `Anthropic::Client.new` takes a `proxy` option. Any middleware registered on the client still runs when the HTTP client is a custom one.